**Saw `session.status_rescheduled` in my Managed Agents logs. Is my session dead?**

It is not. In Claude Managed Agents, `session.status_rescheduled` means a retryable error occurred and the session is (re)scheduling, ready for the orchestration system to pick it up. The event for a session that has ended irreversibly is a different one, `session.status_terminated`.

Two neighboring events help in reading the same logs. `session.status_running` indicates that the session has started running and the agent is actively doing work. `session.error` reports an error that occurred during processing. For a status display, map running to "working" and rescheduled to "waiting to be picked up after a retryable error", and log `session.error` events separately.